**Finding out which MCP clients implement an extension**

To check whether a given Model Context Protocol (MCP) client implements one of the official extensions, look it up in the Extension Support Matrix, published at https://modelcontextprotocol.io/extensions/client-matrix. Its entries are kept up to date by the community. A developer who finds a wrong entry, or whose client has gained support for an extension, changes the matrix by opening a pull request against the `modelcontextprotocol/modelcontextprotocol` GitHub repository.